**`$.theme.set({ colors: theme, style })`**

`$.theme.set({ colors: theme, style })` applies colors and a message style together in the Claude Desktop app's Code tab. A Claude Code mod has to pass the style along with its colors or backdrop in one call. Claude Code versions before v2.1.329 reject any call that includes `style` or `sound`. To keep colors and backdrop on those versions, catch the error, log it, and call again without `style` and `sound`, as in this JavaScript:

```javascript
try {
  await $.theme.set({ colors: theme, style })
} catch (error) {
  $.ui.log(error.message)
  await $.theme.set({ colors: theme })
}
```